Enterprise Frontier Safeguards (EFS) belongs in a new organization for any company that holds two things at once: a Business Associate Agreement (BAA) with Anthropic and Legacy Zero Data Retention (ZDR). Such a company must not confirm that its current organization is free of protected health information (PHI). The warning covers both the Verification Portal, Anthropic's site for applying to programs, and the company's Anthropic account team. EFS is in beta.